Ninety-nine percent of one analytics platform's code was written using Claude Code, according to the company behind it. That company is Omni, whose Code with Claude session listing makes the figure part of a broader claim: that Omni built the best agentic harness for analytics. In Omni's account, Claude models play two roles in this harness, since it was tailored for them and it also runs on them.